**Our Claude apps gateway fails to boot when Postgres comes up a few seconds after it. Anything we can tune?**

Claude Code 2.1.274 addressed this in three ways. First, the gateway now attempts its first Postgres connection up to three times before it exits, so a database that becomes reachable a few seconds late no longer fails the boot. Second, the gateway config gained `store.connect_timeout_seconds`, which lets you lengthen the Postgres connect timeout from its default of 5 seconds. Third, when the database is unreachable, the boot error now points you to `store.postgres_url` and to the timeout you configured, which tells you where to look. If retries alone don't cover your delay, raise `store.connect_timeout_seconds`.